**Our small advisory firm runs on Microsoft 365, not Gmail. I assume Anthropic's Claude for Financial Advisors plugin is really built for Gmail and treats Microsoft as second choice. Is that right?**

No. Claude for Financial Advisors, Anthropic's plugin of ready-to-run workflows for Claude Cowork, ships an email connector for each of two systems: Gmail and Microsoft 365. A connector is the link through which Claude draws data from a third-party tool that the firm already uses. The plugin's email list, `partials/connectors/email-examples.md`, says that either one can be the firm's email, and it states plainly: "The list gives examples, not a preference." Gmail appears first and Microsoft 365 second, but neither is favored.